**I want to contribute to Anthropic's k12-teacher-skills repo on GitHub. Do I have to sign anything?**

Yes. The anthropics/k12-teacher-skills repository includes an Individual Contributor License Agreement, or CLA, at version 2.2, in the file CLA.md. The k12-teacher-skills project is owned and managed by Anthropic, PBC, which the agreement calls the "Company." According to the agreement, Anthropic must have a signed CLA on file from each Contributor, indicating that the person or entity agrees with the license terms. The stated purpose is to clarify the intellectual property license that is granted with Contributions. The repository itself holds the source code and evaluation framework for the agent skills included with Claude for Teachers.